**Managing an account's outbound caller ID numbers in Zoom Phone**

To manage the numbers for an account's customized outbound caller ID in Zoom Phone, call `/phone/outbound_caller_id/customized_numbers`: GET (`listCustomizeOutboundCallerNumbers`) lists them, POST (`addOutboundCallerNumbers`) adds them, and DELETE (`deleteOutboundCallerNumbers`) removes them. Viewing the account's Zoom Phone settings takes `GET /phone/account_settings`, whose operation ID is `listZoomPhoneAccountSettings`. Together these 4 operations make up the Zoom Phone API's Accounts tag in the Zoom plugin's inventory.